Aiko writes a diagnostics screen that tells support staff where a session got its API key. The strings arriving at session start do not match the types in her editor, so she has been casting the value to a plain string and comparing it by hand.

Version 0.3.234 of the Claude Agent SDK for TypeScript addressed that gap. It updated the `ApiKeySource` type to include the values that the `system/init` message actually reports:

- `ANTHROPIC_API_KEY`
- `apiKeyHelper`
- `/login managed key`
- `none`

After upgrading to 0.3.234 or later, Aiko can remove the cast and compare against these four values with the compiler's help. She should copy the strings exactly, including the leading slash and the spaces in `/login managed key`, and give `none` its own label on the screen.